Up to 60% faster inference speed, with no compromise in accuracy, was the gain Anthropic claimed on December 3, 2024 for one of its models running on AWS Trainium2 chips. The 60% figure is an upper bound and applies when latency optimization is enabled. The feature behind it, released that day as a public preview in Amazon Bedrock, is latency-optimized inference for Claude 3.5 Haiku.